**When I define a header for a Claude Tag Bundle credential, I include the "Bearer" part in the value myself, correct? Any size limits?**

Correct. In `BetaClaudeTagBundleCredentialHeaderParam`, the beta API object that defines a header for a credential to send, `value` is the header's whole value with any scheme, as in `Bearer sk_...`. It can be up to 8,192 bytes. The other field, `name`, is an HTTP header name of up to 128 bytes.

The `value` is never returned. `BetaClaudeTagBundleCredentialHeader`, the object describing a header that a credential sends, has just one field: the header's `name`.